**From an npm package to a bundled server**

Two MCP (Model Context Protocol) reference examples that previously ran an npm package now run a bundled server. That change is the one recorded for version 0.1.2 of plugin-dev, Anthropic's Plugin Development Toolkit for building Claude Code plugins. Seven skills and three validation agents made up the version before it, 0.1.1, which the plugin's README identifies as the initial release.